For greater visual density beyond the 25 required charts, an initiating-coverage report can add up to ten more. The choices are customer acquisition trends (19), unit economics evolution (20), a product roadmap timeline (21), a geographic expansion map (22), R&D investment trends (23), sales and marketing efficiency (24), working capital trends (25), a debt maturity schedule (26), ownership structure (27) and analyst price target distribution (35). These form the optional list in the chart index of Task 4 of Anthropic's initiating-coverage skill, in the financial-services repository's equity-research plugin.